**Q: `deny_reason` in Inference hooks: internal log field? I was planning to dump the full scan report in there.**

It isn't internal. When your AI security server, the HTTPS service that gives Anthropic allow or deny verdicts, blocks a request, the `deny_reason` text it returns is what the end user sees. The text is also truncated at 500 characters, so anything in a long report past that point never reaches the reader. Keep the message within the limit and phrase it for the person who was blocked. Detailed scan results can go in your own verdict records, stored with the `reference_id` that also appears on the `inference_hooks_request_denied` activity in the Activity Feed. Inference hooks are available only to Claude Enterprise organizations.